# Pre-launch checklist for streamed thread turns in Ruby, PHP and C#

Run through these items before shipping a chat feature that streams replies through the SDK helper for message threads. Message threads are a beta of the Claude Messages API that stores a conversation on the server for a short time.

1. **Confirm the SDK release.** The helper arrived in Ruby 2.2.0, PHP 1.2.0 and C# `Anthropic` 13.2.0.

2. **Check the method names.**

   ```
   Ruby:  client.beta.messages.thread(...)
          thread.send_message({...})
   PHP:   $client->beta->messages->thread(...)
          $thread->send([...])
   C#:    client.Beta.Messages.Thread(new ThreadCreateParams { ..., Messages = [] })
          await thread.Send(...)
   ```

   Ruby differs from PHP here: its turn method is `send_message`, not `send`.

3. **In C#, bring in the namespace and set `Messages`.** `Thread` is an extension method that lives in `Anthropic.Helpers.Beta`. `ThreadCreateParams` requires `Messages`, which is why the call above passes an empty collection.

4. **End every stream properly.** Each streamed turn must be consumed to the end or closed, which leaves the thread free for the following turn. Test the paths that exit early, such as a closed browser tab or an exception inside the read loop.

5. **Write the recovery for a dropped stream.** None of these SDKs' helpers retries a stream that disconnects. Your code re-sends the interrupted turn by calling the send method (`send_message`, `send` or `Send`) with no messages.

6. **Decide where the history lives.** The helper holds the conversation only in memory. If a chat has to survive a process restart, save your own copy.